Dynamic filtering is a capability of the new versions of Anthropic's web search and web fetch tools, released on February 17, 2026, alongside Claude Opus 4.6 and Claude Sonnet 4.6. With it, Claude natively writes and executes code while a web search is under way, and that code filters the results before they reach the context window. Anthropic presented the change as a way to improve both Claude's accuracy and its token efficiency on web searches.